Not every layer of a Zoom Virtual Agent integration is required. An Android or iOS app may add a native bridge, and a team may add backend automation built on OAuth plus REST APIs for the knowledge base (KB), but each of these is marked optional. The architecture that marks them this way appears in the virtual-agent skill of the Zoom plugin, a partner-built Claude plugin in anthropics/knowledge-work-plugins.